For a multiple-choice question where the chosen option comes first in the reply, losing the end of the output does little harm, because the answer has already been given. Such replies, along with short answers that lead with the result, are usually the most appropriate place for a hard length limit on the Claude API. The limit is a blunt tool: the API stops the response at the set token count, possibly mid-sentence or mid-word, and cleanup may be required afterward. The parameter that sets it is `max_tokens`.